# What an open workflow run blocks, and what it leaves free

In Claude Managed Agents, a workflow run is one execution of a program that the agent wrote to direct many other agents in session threads. The feature is in beta on the Claude API, Claude Platform on AWS and Claude Models on Google Cloud (Anthropic managed). A run is open until it has ended, and a paused run still counts. During that time, management requests fall into three groups.

**Refused.** Changing the session's `agent` returns 400 with `error.details.error_code: "workflow_run_open"` if any run is open. Adding other fields, such as `budget`, doesn't produce a partial update, since the whole request fails. The remedy is to wait for every run's `workflow_run.status_ended` or to have the agent stop its runs. The underlying agent remains editable, and the session keeps its own copy. Archiving a run's thread meets the same error whether the run is running or idle, unless the server archived that thread already. This case needs no remedy, because archiving those threads is the server's job.

**Unpredictable.** Archiving or deleting the session might succeed, or might return 400 in any session status, possibly with the `"workflow_run_open"` code. The dependable sequence is to end the runs first, by asking the agent or by waiting, and to send the request when the session is `idle`. Waiting on a paused run is slow, as it ends unaided only when its lifetime passes.

**Allowed.** Replies to a run thread's tool calls and confirmations go through. Those events come on the primary stream with `session_thread_id` naming the thread. Reply on arrival, with the event's `id` in `tool_use_id` or `custom_tool_use_id`. Holding the reply for `session.status_idle` stalls the thread, because the session can remain `running` while sibling threads work.